**I made just one streaming call and it sat there for almost a minute. Does each search need its own request, or is something happening behind the scenes?**

A lot happens inside that one request. With server-side tools in the Messages API, a single streamed call can have Claude write and execute search code several times before it returns. The Claude Cookbook's agentic search notebook (published June 25, 2026, Anthropic Python SDK, configured with `claude-sonnet-5-5`) showed this in its demo run. One question about bank CEOs took 4 code-execution tool calls and 56 seconds, all within one turn of `client.beta.messages.stream()`. It used 130 input tokens, 3,842 output tokens and 39,703 cache-read tokens. The input figure was small because prompt caching was on and most of the context arrived as cache reads.